When Claude doesn't ask a developer to allow the origins that an MCP App view embeds, the age of the connector is one possible cause. Removing the connector and adding it again is the step to take if it was added many months ago. Such an old connector may not be counted as custom, the category for connectors that a user adds by URL, under Claude's rules for embedded sites.